**My Claude Code plugin ships a subagent whose frontmatter name is `reviewer`. What do I put in a SubagentStart or SubagentStop matcher to target exactly that agent?**

Write `^my-plugin:reviewer$`, assuming the plugin-scoped identifier is `my-plugin:reviewer`. For plugin-shipped subagents, the agent type that Claude Code matches against is that scoped identifier and not the bare `reviewer` from the frontmatter.

The anchors matter because of the colon. A matcher containing it is handled as a regular expression, so `^` and `$` are what make the match exact.

```json
{
  "matcher": "^my-plugin:reviewer$"
}
```

The same string works in both `SubagentStart` and `SubagentStop` entries, since the two events match on the same agent type values.